A person who uploads financial documents and asks for a plan analysis can come away with a clear action plan, a scenario explorer to interact with, and a working model showing probability distributions over the scenarios it covers. Those are the outputs Claude Opus 5.5 produces for this task. Unlike a licensed advisor, Opus 5.5 does not take in someone's whole financial picture, tax situation or personal circumstances, since it models scenarios from the supplied inputs and general financial principles.